Session deletion through the Compliance API (a beta endpoint, on the Enterprise plan with the API enabled) doesn't touch Slack: a Claude Tag thread's messages and files remain there. When someone mentions Claude in the thread afterward, Claude starts a new session that reads the thread again, including its own earlier replies. A message that should stay out of the new session's transcript needs to be deleted in Slack first.